# Questions and answers: operating workload authorization grants

Workload authorization grants (WAG) are part of agent identity in Claude Managed Agents. Anthropic signs a grant for an agent and exchanges it for an access token to an MCP server, based on a `wag` credential in a vault.

**Which header do my requests need?**
Send `managed-agents-2026-04-01` as the beta header. In cURL, that is `-H "anthropic-beta: managed-agents-2026-04-01"`.

**Is WAG generally available on any model?**
No. Its status is beta for every model, through Managed Agents on the Claude API, and your organization has to request access.

**How do I find out about connecting my identity provider?**
Mention the provider in your access request. Controlling agent access through an identity provider is itself a beta capability.

**Do I have to refresh tokens?**
Anthropic handles that. It asks for an access token when a call first requires one, and asks again as the token approaches expiry or after the server returns a 401.

**Does every session fetch its own token?**
Sessions of one agent share a token when they use the same credential. A different agent receives a separate token.

**What happens if many new tokens are needed in one minute?**
The number of grants signed for your organization each minute is capped. Past the cap, calls requiring a new token fail until the next minute.

**Is WAG eligible for zero data retention (ZDR)?**
It isn't, unless you run self-hosted Managed Agents under Legacy ZDR. A session is a stateful resource, and its transcript persists until you delete it.

**Is it eligible for HIPAA?**
No. The lack of HIPAA eligibility extends to every sub-feature of Managed Agents, WAG included.